**Review request: a retry loop that nudges stopped turns**

*My client for self-hosted Claude Managed Agents watches for `tool_use_limit_reached_error` and sends a "keep going" message each time. Seems harmless, since the limit stops runaway agents anyway. Anything missing?*

A spending cap is missing. Sending a `user.message` event is the correct way to continue a turn that ended with `tool_use_limit_reached_error`, so that part of your loop is right. But once a client sends that message automatically, the error no longer halts the session, and the session can spend an unlimited amount.

Set a session budget before you turn the loop on. A Managed Agents budget's amount is in cents, so `"500"` means $5.